A freelance developer has changed the agent's Python code on her laptop and now needs the new version packaged and uploaded to AWS. In Anthropic's archived riv2025-long-horizon-coding-agent-demo repository, that means building the Docker image and pushing it to ECR, where the image is stored. She first needs the ECR URI, which `make show-config` prints as `ECR_URI`. She then logs in, builds and pushes:

```bash
make show-config   # look for ECR_URI

aws ecr get-login-password --region us-east-1 --profile default | \
  docker login --username AWS --password-stdin <ECR_URI>
docker build --platform linux/arm64 -t <ECR_URI>:latest .
docker push <ECR_URI>:latest
```

The first pipeline passes the AWS password straight into `docker login`. The `--platform linux/arm64` flag has to stay in the build command, because Bedrock AgentCore, which runs the agent's container, runs on Graviton and the images must be ARM64.